**Two `display` values compared: `"summarized"` and `"titles"`**

`display: "summarized"` and `display: "titles"` are Claude API thinking settings that treat progress updates differently. Progress updates (beta) are notes between tool calls, written as `thinking` blocks by supported models such as Claude Opus 5.5.

| `display` | Update block |
|---|---|
| `"summarized"` | Has text, with nothing to tell it from reasoning |
| `"titles"` | Has at most one thinking title |